At an architecture firm, staff keep a shared note of text to paste into requests: the brand fonts, the layout for site reports, the steps for the firm's cost analysis. The developer building the firm's assistant keeps a similar private note about her own deployment habits.

Both notes are good candidates for Agent Skills, the organized folders of instructions, scripts and resources that extend Claude through the Claude API. Organizations use Skills to apply brand formatting to documents, to structure notes and reports around company templates, and to run company-specific analytical procedures. Individuals use them for custom document templates, specialized data pipelines, and conventions for code generation or deployment.

Each note becomes a directory with a `SKILL.md` file, uploaded as a custom Skill. A Messages API request then names it in the `container` parameter with `"type": "custom"` and its `skill_id`, and includes the code execution tool.